The host flow in the Zoom plugin's iOS Join/Start Pattern, a Meeting SDK example in the anthropics/knowledge-work-plugins repository, ends with a permission check. Once the app has called the start path with the host token, its third and last step reads: "Validate host-only feature permissions before showing controls." The check comes first, and the controls appear in the iOS app after it.